**Worked example: a C# editing session with C# LSP**

Consider a developer who uses Claude Code and has installed two things: the C# LSP plugin (csharp-lsp) from the Claude plugin marketplace, and csharp-ls, the language server that analyzes C# code for the plugin. The task is to change a method in a .cs file. Each stage below is matched to a feature that the plugin's marketplace listing describes.

**Opening the project.** Because the plugin and the server are both installed, Claude Code supplies its enhanced C# support automatically. The developer opens the C# project and begins.

**Understanding the method.** Symbol navigation and hover documentation are available for .cs files. Go-to-definition leads to the place where the method is defined, and find references shows the places that use it.

**Writing the change.** Intelligent code completion helps with the new code, and smart suggestions are based on the context of the project.

**Catching a mistake.** Suppose the edit introduces an error. Errors are detected and reported automatically. Diagnostics, the reports of problems in the code, are real-time and appear inline, and quick-fix suggestions come up as the developer works.

**Restructuring.** If the method needs reorganizing, the plugin's refactoring capabilities apply to the .cs file.

**Tidying up.** Code formatting is the last stage of this session. The plugin's formatting supports .editorconfig, which is relevant if this project has such a file.